**Q: So here's my situation: some reads only need the things a user can interact with, and others need the stuff that's outside the viewport too. Can `read_page` do both?**

It can, through its `filter` parameter. In the browser toolset of the Claude Platform's beta Messages API, `filter` has the type `BetaBrowserReadPageFilter` and accepts either `"all"` or `"interactive"`. That gives three behaviors. Leaving `filter` out includes every visible element in the accessibility tree. Passing `"interactive"` restricts the tree to interactive elements only. Passing `"all"` additionally includes off-viewport elements, so it is broader than the default. For the first kind of read:

```json
{"filter": "interactive"}
```

For the second:

```json
{"filter": "all"}
```